Three kinds of open item are flagged inline while a deposition outline is being built and reviewed. A pending record or authority cite gets `[CITE NEEDED: specific cite]`. A legal point such as a rule, deadline or scope-of-questioning limit that has not been confirmed against current authority gets `[UNCERTAIN: legal proposition]`. A fact unconfirmed against the record gets `[VERIFY: factual assertion]`. Anthropic's `/deposition-prep` skill (litigation-legal plugin, claude-for-legal repository) lists them under the heading "Marker discipline."